**All customers' saved conversations in one pile**

Dmitri maintains a recipe-costing agent for restaurant groups, built on the Claude Agent SDK. So that chefs can resume a conversation after a container restart, he copies every transcript to one shared storage area, with no separation between restaurant groups.

The feature he relies on is a `SessionStore` adapter, which mirrors session transcripts to durable storage such as an object store, a key-value store or a database. In a multi-tenant deployment that passes a `SessionStore`, each tenant should get its own storage location. A separate key prefix in the adapter is one way to do it, so Dmitri has his adapter write each restaurant group's transcripts under that group's own prefix.

The store mirrors transcripts only. `CLAUDE.md` memory files and working-directory artifacts need a shared volume or separate syncing.